A newsletter editor wants a summary prepared every day without anyone pressing a button, and she asks her developer whether that is an intended use or a workaround. According to the example bank of the launch-your-agent skill, collected 2026-06-14, the launch post names a daily digest and a nightly data sync as intended uses of scheduled deployments in Claude Managed Agents.

For a worked case, the developer can read the Scheduled deployments docs page. Its running example is a weekly compliance scan with this cron schedule, in the America/New_York time zone:

```
0 20 * * 5
```

That schedule belongs to the weekly example, so a daily digest would need its own expression.